When a rollout team wants adoption of Claude Cowork to be driven from within each team, it can find people in the departments and give them what they need to lead that effort. Those people are called department champions, and the work of recruiting and equipping them is a champion program. Claude Academy offers rollout teams a resource for building one.